A freelance iOS developer named Tomás works on a MacBook and wants to restrict where Claude Code's shell commands can write files and which servers they can reach. A colleague on Linux told him about installing extra packages first, so he has been hunting for the Mac equivalents.

He can stop looking. The feature he wants is Bash sandboxing in Claude Code, and on macOS it runs with nothing to install. The packages his colleague mentioned, bubblewrap and socat, are what the Linux sandbox uses, on Linux and WSL2.

Tomás can go straight to turning it on. In his project he types `/sandbox` in Claude Code, presses Enter, and picks a sandbox mode on the **Mode** tab. Bash sandboxing limits writes and network connections, but it isn't a security boundary.